Grace, a QA tester at a recipe app, sees a custom tool on the list of tools chosen to supply links, yet she notices that the listed spelling starts with a capital letter while the tool's real name is all lower case. She asks whether that difference matters.

It does. The app's assistant is a Managed Agents agent on Amazon Bedrock, and Grace is reading it through the `anthropic_beta_bedrock_agent` data source of the Anthropic Terraform provider, which is in public beta. Under `tools.agent_toolset_20260401.configs.web_fetch.url_sources.client_tool_results`, the `only.tools` list names tools whose results contribute URLs that web_fetch may fetch, and `except.tools` names tools whose results do not.

Every entry in either list has a read-only `name` string holding the tool's name. That name is compared exactly, so upper and lower case letters are different, and the capitalized entry does not match the lower-case tool.